An auditor has asked Fatima, an Owner of a publishing house's Claude Enterprise organization, for a document showing how the company's Claude settings are configured. Her first idea was to paste screenshots into a slide deck.

The security center, which compares those settings with Anthropic's recommended configuration, produces a report for sharing with auditors. Working in a web browser, Fatima opens her account menu in Claude, chooses "Organization settings," selects "Security posture," then selects "Download report" and saves the result as a PDF.

The report separates two kinds of evidence: it marks the controls that were checked automatically and the ones an Owner confirmed, so the auditor can tell them apart. Fatima should describe the PDF accurately when she sends it, since it isn't a security certification.